Wei is setting up a shared HTTP client for a platform team and needs to decide which Anthropic-specific headers to attach when the team reads an agent thread's history through AWS. He does not want to copy values from an unrelated integration.

The List Session Thread Events endpoint of Claude Managed Agents on Amazon Bedrock accepts two such headers, and both are marked optional. The `anthropic-version` header is a string. The `anthropic-beta` header is an array of AnthropicBeta values. Anthropic's example request for this beta endpoint sends these two values:

```bash
-H 'anthropic-version: 2026-10-21' \
-H 'anthropic-beta: managed-agents-2026-04-01'
```

Wei configures his client to send the same pair on calls to `GET /anthropic/v1/sessions/{session_id}/threads/{thread_id}/events`. Authentication is a separate matter from these two headers: the example request is signed with AWS SigV4 using AWS credentials.